**Q: We manage MCP servers for the Claude Office add-ins in the Enterprise Admin Console. Where's the `discover` option, and how does the add-in decide whether to ask for sign-in?**

There isn't one. `discover`, which controls OAuth sign-in, is a field of entries in the `mcp_servers` configuration key. A server that the add-in (Excel, PowerPoint, Word, or Outlook, on a third-party platform) gets from the Enterprise Admin Console has no such field. Its behavior follows from the rest of its configuration. With no headers, the server always offers a sign-in. With headers and no OAuth setting, it connects as soon as the add-in loads. A server that needs no authentication can be listed in `mcp_servers` with `"discover": false`.